A long Claude API request that runs out of server time usually does not end in an error when the Resumable Messages beta is enabled. It gets a `timeout_error` only if there is no new output or a clean stop isn't possible. Otherwise the API returns a 200 response, occasionally before the configured time has passed. If a resumption token comes with it, the procedure for continuing after `max_tokens` applies unchanged. The response identifies this stop as follows:

```json
{
  "stop_reason": "server_timeout"
}
```